# Decision guide: what to do after an Apollo contact card

The enrich-lead skill is part of the partner-built Apollo plugin for Claude Code and Cowork, found at partner-built/apollo/skills/enrich-lead/SKILL.md in the anthropics/knowledge-work-plugins repository on GitHub. Given a name, company, LinkedIn URL or email, it produces a full contact card covering email, phone, title and company intel. Once the card is shown, the skill has Claude ask the user which of four actions to take. The choice depends on what the user wants next.

**If the goal is to keep this person on record,** choose "Save to Apollo". Claude is instructed to create the person as a contact through `mcp__claude_ai_Apollo_MCP__apollo_contacts_create`, with this setting:

```
run_dedupe: true
```

**If the goal is outreach,** choose "Add to a sequence". Expect a question first, because the skill tells Claude to ask which sequence to use before running the sequence-load flow. The plugin's README describes the related `/apollo:sequence-load` skill as finding leads, enriching them and bulk-loading them into an outreach sequence.

**If more names at the same company are needed,** choose "Find colleagues". The skill has Claude run `mcp__claude_ai_Apollo_MCP__apollo_mixed_people_api_search` with `q_organization_domains_list` set to that company.

**If the role matters more than the employer,** choose "Find similar people". This searches for people with the same title or seniority at other companies.

The last two options differ in what stays fixed. "Find colleagues" holds the company constant, and "Find similar people" holds the title or seniority constant while looking at other companies.